**Q: How do I get around a long Claude Code conversation in VS Code with a screen reader?**

The chat panel of the Claude Code VS Code extension supports screen readers from extension version 2.1.236 and offers three ways to move:

- **Jump between turns** with heading navigation. Every prompt and its reply has a hidden heading, labeled with the prompt that started it.
- **Read at your own pace** by pressing `Tab` until focus reaches the conversation.
- **Go to the newest message or a waiting permission prompt** by running **Claude Code: Focus Last Message** from the Command Palette. This command requires extension version 2.1.268 or later.

Open the Command Palette with `Cmd+Shift+P` on Mac or `Ctrl+Shift+P` on Windows and Linux.